Data that a Claude Enterprise organization sends to a third party through certain features is outside Anthropic's Business Associate Agreement (BAA), even though members can still use those features. An administrator who turns one on takes responsibility for the workforce using it in line with applicable legal obligations. Two features with this limit are Enterprise Search, known as "Ask Your Org", and MCPs / Connectors.